**Keeping a stricter agent tool policy through an upgrade**

An unwritten permission policy survives the upgrade if it is protected beforehand, either by stating it in the configuration or by adding the `default_config` or `configs` containing it to `ignore_changes`. Otherwise, wherever a `default_config` or a tool listed in `configs` has a non-default policy that the configuration never writes, a single update is planned. With `agent_toolset_20260401`, the result is the looser `always_allow`. This concerns `anthropic_beta_agent` resources upgrading to version 0.2.0 of the Anthropic Terraform provider.